**What gem gives me MCP in Ruby?**

*Q: Gem name for writing a Model Context Protocol server in Ruby? And does it handle stdin/stdout communication or do I write that myself?*

A: The gem is called `mcp`. It is the Model Context Protocol (MCP) SDK for Ruby, and it ships classes for implementing a server and for the stdio transport, which carries messages over standard input and output. Load it at the top of your server file:

```ruby
require "mcp"
```

The Ruby weather server tutorial (docs version 2026-07-28) loads it alongside `json`, `net/http` and `uri`, and expects SDK version 1.6.0 or higher on Ruby 3.4 or higher.